Step 1 of the ip-clause-review workflow in Anthropic's ip-legal plugin is called Orient. Claude reads the whole agreement once, fast, and answers five questions. What kind of agreement is it? Which side is the company on for IP? Who is the counterparty, and how sophisticated (individual, startup, BigCo)? Does consideration flow for the IP specifically, as salary, fee, royalty, upfront payment, equity or none? What are the governing law and venue, and does the practice profile flag that jurisdiction as escalate/never?